**The `file_id` path parameter of Get File Metadata**

`file_id` is the only path parameter of the Claude API's beta Get File Metadata endpoint. Its type is string, and its value is the ID of the File whose metadata the caller wants. It fills the last segment of the request path:

```
GET /v1/files/{file_id}
```

A file ID looks like `file_011CNha8iCJcU1wXNR6q4V8w`, so a request for that file goes to `/v1/files/file_011CNha8iCJcU1wXNR6q4V8w`.